`helm template` turns the Anthropic MCP tunnel chart and a `values.yaml` file into Kubernetes manifests that can be read before installation. MCP tunnels on Claude Platform are in research preview. For chart version 2.1.0, with release name and namespace both `mcp-tunnel`, the rendered output lands in `rendered.yaml`:

```bash
helm template mcp-tunnel \
  oci://us-docker.pkg.dev/anthropic-public-registry/charts/mcp-tunnel \
  --version 2.1.0 \
  -n mcp-tunnel \
  -f values.yaml > rendered.yaml
```

Nothing in the command changes between the programmatic-access path (Workload Identity Federation) and manual provisioning.